`move-or-cancel-appointment` is the skill in the Appointment Booking for GoHighLevel plugin, listed in the Claude marketplace, for changing an existing booking. It moves a GoHighLevel appointment to another time or cancels it. Its description sets two conditions: the action happens after approval, and a free time is checked first. It names trigger words including reschedule, move, change, push back, postpone, cancel and call off.